Anthropic's recommended export prompt for importing memory into Claude tells your current AI service which categories to cover. They are: instructions about how to respond (tone, format, style, "always do X", "never do Y"); personal details (name, location, job, family, interests); projects, goals and recurring topics; tools, languages and frameworks you use; preferences and corrections you have made to its behavior; and any other stored context. Imports are experimental, and Claude's memory focuses on work topics, so personal details unrelated to work may not be retained.